# Decision Guide: Permissions for a Shared Claude Project

On Claude for Work plans (Team and Enterprise), a Claude project can be shared with other members of the organization. A project is a workspace with its own chats, knowledge base (uploaded documents) and instructions (guidance on how Claude responds). Three permission levels control who can do what.

| Level | What it allows |
|---|---|
| Can view | View project contents, access knowledge and chat, with no ability to make changes |
| Can edit | Modify instructions, update knowledge, manage members and actively contribute |
| Project creator | Control everything, including who sees the project |

**Does the person only need to use the project?** Choose "Can view." It amounts to read-only access with discussion rights.

**Will the person maintain the project?** Choose "Can edit." Keep in mind that this level covers instructions and member management as well as knowledge.

**Who should see the project at all?** The creator decides. The creator can share with specific people or make a private project visible to the entire organization.

**Has someone's role changed?** The creator can modify permissions or remove access as needed.

**Should teammates continue from your conversation?** Make the chat public, so that they can view it and build on the work.

Consider a brand team that creates a project holding voice and tone guidelines, meant to help anyone at the company write like a marketer. The brand team members who maintain the guidelines get "Can edit," while colleagues who only write with them get "Can view." Multiple members can then work together in one project environment, with documents contributed and chats created by different people.